**Q: My Zoom automation script works locally and I want to ship it in containers. What does the Zoom plugin's S2S guide suggest for production?**

For production, the Zoom plugin's guide "Backend Automation with Server-to-Server OAuth" (anthropics/knowledge-work-plugins) supplies a docker-compose file with two services. One is `redis`, running the image `redis:7-alpine`. The other is `automation-service`, which depends on it:

```yaml
services:
  redis:
    image: redis:7-alpine
    
  automation-service:
    build: .
    environment:
      - ZOOM_ACCOUNT_ID=${ZOOM_ACCOUNT_ID}
      - ZOOM_CLIENT_ID=${ZOOM_CLIENT_ID}
      - ZOOM_CLIENT_SECRET=${ZOOM_CLIENT_SECRET}
      - REDIS_URL=redis://redis:6379
    depends_on:
      - redis
```

Four environment variables configure the automation service. `ZOOM_ACCOUNT_ID`, `ZOOM_CLIENT_ID` and `ZOOM_CLIENT_SECRET` pass in the Zoom app credentials, and `REDIS_URL=redis://redis:6379` points the service at the Redis container that caches the token.